The "Needs the permission" badge, on the smart reports Manage access screen in Claude Enterprise, marks a person who has no role granting permission to run smart reports. One cause is removal from the smart reports delegates group. Clicking "Add to the Smart Reports delegates role" on their row adds them back. If the automatically created role itself lost the permission, restore it in Organization settings > Roles first.